**If I leave out `tools`, does my subagent get none?**

Q: I skipped the `tools` field on my subagent, thinking that would give it an empty toolbox. Is that how the Python Agent SDK treats it?

A: It's the opposite. When an `AgentDefinition` in the Python Agent SDK (`claude-agent-sdk`) omits `tools`, the agent inherits every tool that is available to subagents. The field is optional, and when you set it, it holds the list of tool names the agent has available. To limit a reviewer subagent to three tools, name them:

```python
from claude_agent_sdk import AgentDefinition

reviewer = AgentDefinition(
    description="Reviews code changes",
    prompt="You are a code reviewer. Report issues in the diff.",
    tools=["Read", "Grep", "Glob"],
)
```